**Q: I'm a new paralegal about to open my first matter in the ip-legal plugin. What will I be asked, and what if we don't know who the infringer is yet?**

Running `/ip-legal:matter-workspace new <slug>` in the ip-legal plugin of Anthropic's claude-for-legal repository starts an intake interview with seven items. They are the client, the counterparty, the matter type, the confidentiality level, the key facts in 2–5 sentences, any matter-specific overrides to the practice posture, and related matters, given by their slugs (short names). An unidentified opponent is anticipated. The counterparty may be multiple parties or, for watch-triggered matters, an "unknown third-party infringer". An example override is "client wants aggressive posture for this mark only".